The deferred result block, such as `web_fetch_tool_result`, opens the Claude API response that completes a mixed turn. A mixed turn is one where Claude directly called a server tool (one the API runs, like `web_fetch`) in parallel with a client tool (one your code runs). The server tool waits until you return the client `tool_result` blocks. The next response then lists the server tool's result first, Claude's newly written content after it, and a fresh `stop_reason`.

```json
{
  "stop_reason": "end_turn",
  "content": [
    {
      "type": "web_fetch_tool_result",
      "tool_use_id": "srvtoolu_01HxbWnMRmbWyMfUtJKC45rA",
      "content": {
        "type": "web_fetch_result",
        "url": "https://example.com/article",
        "content": {
          "type": "document",
          "source": {
            "type": "text",
            "media_type": "text/plain",
            "data": "Full text content of the article..."
          }
        }
      }
    },
    {
      "type": "text",
      "text": "The article argues that... and your machine is running Linux..."
    }
  ]
}
```